**Triggering a real deploy in tests is a pain, so we simulate the webhook payload and call that end-to-end. Surely Anthropic's On-Call Kit would count that as verified?**

It would not. The deploy-rollout triage reference in the On-Call Kit (anthropics/oncall-kit) states the rule this way: "An e2e test must enter the pipeline at the same door production traffic does." A test that injects a payload downstream of the sender never exercises the sender, so it says nothing about whether the sender works. In the file's fictional incident INC-142, three separate "verified" claims traced back to tests that bypassed the one broken component, because triggering a real deploy had been inconvenient. When the real sender cannot be triggered, the reference says to write that down as a known coverage gap and to withhold the green checkmark.